After several evenings of prompt edits, the maker of a language-tutoring app can't say which edit raised her eval score. She has been changing the prompt, running the eval and jotting numbers in a notebook, and the notes no longer match the code.

The `/claude-api hillclimb` loop, which improves a Claude-powered app against a fixed eval, gives every round the same sequence. The round applies a change and records it in `vN/change.*`, inside that round's directory. It then runs the eval. Once the results are verified on disk, it regenerates `report.html` with the report builder, in either its full or its lite form. She is told the score and the path to open, and the next change is picked. Each tutoring-prompt edit thus has a written record in the same directory as the results it produced.